**The Messaging tag of the Zoom Contact Center API**

Messaging is a tag, meaning a named group of endpoints, that holds exactly one operation. That operation sends a message. It is a POST request to `/contact_center/messages`, and its operation ID is `SendaMessage`, with a lowercase "a" in the middle. The Zoom plugin in Anthropic's knowledge-work-plugins GitHub repository lists it in its Contact Center endpoint inventory.

```
POST /contact_center/messages   SendaMessage
```